**Decision guide: stream method or feature client in the Zoom Video SDK for Web?**

Once a session is joined, a feature in the Zoom Video SDK for Web is reached through one of two routes. The first is `stream`, the media stream returned by `client.getMediaStream()`. The second is a feature client, an object that the main client returns for a single feature. The choices below follow the Video SDK for Web guide in the partner-built Zoom plugin, which is kept in Anthropic's knowledge-work-plugins repository.

**Is the task about the user's camera?** Use the stream. `await stream.startVideo()` turns the camera on, `await stream.stopVideo()` turns it off, and `await stream.switchCamera(deviceId)` selects another camera.

**Does the user want a different audio device?** This is also the stream's job. Choose `await stream.switchMicrophone(micId)` when the microphone should change and `await stream.switchSpeaker(speakerId)` when the speaker should.

**Should the user's screen be shared?** Stay with the stream. Sharing begins with `await stream.startShareScreen(canvas)` and ends with `await stream.stopShareScreen()`.

**Is it chat, recording, transcription or the command channel?** Ask the main client for the matching feature client first.

- For chat, call `client.getChatClient()`, then send a message with `await chatClient.send('Hello!')`.
- For recording, call `client.getRecordingClient()`, then begin cloud recording with `await recordingClient.startCloudRecording()`.
- For transcription, call `client.getLiveTranscriptionClient()`, then begin with `await transcriptionClient.startLiveTranscription()`.
- For the command channel, call `client.getCommandClient()`.

A recording request, for example, takes two lines:

```javascript
const recordingClient = client.getRecordingClient();
await recordingClient.startCloudRecording();
```